**Exercise: from a session list to one transcript with cURL**

This exercise needs a Claude Enterprise organization and a Compliance Access Key that holds the `read:compliance_user_data` scope. It uses the two Compliance API endpoints for remote sessions. The term covers Cowork sessions started on claude.ai web or mobile and Claude Tag sessions started in Slack, which run in the cloud in Anthropic-managed environments. It also covers Claude Tag sessions on a self-hosted runner pool. Coverage of some products is in beta.

**Part 1: list metadata.** Bound the list in time with a `created_at` range parameter. The operator is appended after a dot, and the value is an RFC 3339 timestamp.

```bash
curl --fail-with-body -sS -G \
  "https://api.anthropic.com/v1/compliance/apps/sessions/remote" \
  -H "x-api-key: $ANTHROPIC_COMPLIANCE_ACCESS_KEY" \
  -H "anthropic-version: 2026-10-21" \
  --data-urlencode "created_at.gte=2026-06-01T00:00:00Z" \
  --data-urlencode "limit=100"
```

**Part 2: fetch a transcript.** Copy an `id` from the response into the path of the messages endpoint.

```bash
curl --fail-with-body -sS \
  "https://api.anthropic.com/v1/compliance/apps/sessions/remote/cse_01WpQrStUvXyZaBcDeFgHjK6/messages" \
  -H "x-api-key: $ANTHROPIC_COMPLIANCE_ACCESS_KEY" \
  -H "anthropic-version: 2026-10-21"
```

**Check your understanding.**

*Which operators can follow `created_at`?* The four operators are `gte`, `gt`, `lt`, and `lte`. Adding `created_at.lt=2026-07-01T00:00:00Z` to Part 1 closes the window at the end of June.

*Does the messages endpoint need a different scope from the list?* It does not, since both require `read:compliance_user_data`.

*Which limits did these two calls draw on?* Each counted against the shared Compliance API rate limit and also against a second request budget specific to the remote session endpoints. A loop that fetches many transcripts has to stay within both.